A conference organiser has 250 breakout sessions to schedule and plans to create them all in one evening under her own Zoom login. Her developer checks whether a cap will stop the script partway.

There is one. According to the `build-zoom-rest-api-app` skill in the partner-built Zoom plugin (anthropics/knowledge-work-plugins), meeting and webinar create/update operations are limited to 100 per day per user, and the count resets at 00:00 UTC. The limit covers updates as well as creations.

For bulk work, the skill recommends distributing operations across different host users. Because the cap is per user, 250 sessions split among three hosts keeps each under 100. With Server-to-Server OAuth, the host is chosen by the user ID or email in the path, as in `https://api.zoom.us/v2/users/HOST_USER_ID/meetings`.